# Agent view in Claude Code, May 2026

A developer who runs several Claude Code sessions at once needs one place to see them. Claude Code 2.1.139, released May 11, 2026, supplied that place with agent view, which shipped as a Research Preview. Running `claude agents` opened a single list of every Claude Code session, whether it was running, blocked on you, or done.

The releases that followed made the view easier to narrow and to configure. Version 2.1.141 (May 13, 2026) added a directory filter, so the list could be scoped to one path:

```bash
claude agents --cwd <path>
```

One day later, version 2.1.142 (May 14, 2026) added eight flags for configuring the background sessions dispatched from the view: `--add-dir`, `--settings`, `--mcp-config`, `--plugin-dir`, `--permission-mode`, `--model`, `--effort`, and `--dangerously-skip-permissions`. The two additions did different jobs. `--cwd` decided which sessions were listed, while the eight flags configured the sessions being dispatched.

Background agents could also be launched with `/bg` or `←←`. Before 2.1.141, an agent launched that way reverted to the default permission mode; from that release it preserved the mode that was current. The same release dealt with clutter. Empty idle background sessions left over from pressing `←` were automatically retired by the daemon after 5 minutes.